Whenever her short-lived identity certificate is renewed, Wen closes her long-running Claude Code session and starts a fresh one, assuming there is no other way to load the new files.

From Claude Code v2.1.232, she can rotate the mutual TLS (mTLS) client certificate and key without that restart. She writes the new files over the old ones at the same paths, the ones set in `CLAUDE_CODE_CLIENT_CERT` and `CLAUDE_CODE_CLIENT_KEY`. When an API request then fails with a connection-level error, for example a connection reset or a TLS handshake error, Claude Code re-reads both files and retries the request using the new pair.

Versions before v2.1.232 didn't re-read on connection errors. They held on to the pair already loaded until Claude Code next applied settings or was restarted. If requests keep failing with an HTTP error after the swap, Wen still needs to restart.